The ferry-timetable chatbot at a coastal transit operator reaches Claude through Claude in Microsoft Foundry, and a newer prototype uses Claude Models on Google Cloud (Google managed). Its developer labels both arrows on the system diagram "processed by Anthropic," reasoning that Claude is Claude everywhere.

Only one label is right, because the platform determines who the data processor is. Anthropic holds that role on four platforms: Claude in Microsoft Foundry, the Claude API (`api.anthropic.com`), Claude Models on Google Cloud (Anthropic managed) and Claude Platform on AWS. On the other two, Claude Models on Google Cloud (Google managed) and Amazon Bedrock, the role belongs to the cloud provider.

The developer keeps the Foundry label and changes the prototype's arrow to the cloud provider. For the prototype's equivalent controls, the place to look is that platform's own data retention and compliance documentation.